Moving an existing Rust request onto a Claude API beta feature changes the imports as well as the call. `MessageParam` becomes `BetaMessageParam`, following the `Beta` prefix that most beta types carry. The params type keeps its name, `MessageCreateParams`, which makes the import easy to miss: it has to come from `types::beta::messages` instead of `types::messages`. The request is then sent through `client.beta().messages()`. The Rust SDK (the `anthropic` crate) is in beta, and a minor release can change its interface.

```rust
// Before: use anthropic::types::messages::{MessageCreateParams, MessageParam};
use anthropic::types::beta::messages::{BetaMessageParam, MessageCreateParams};
```